The proxy variables that Claude Desktop on 3P gives a plugin marketplace's `credentialHelper` script, `HTTPS_PROXY` and `HTTP_PROXY`, are resolved for one host: the marketplace's own. They nevertheless apply to every host the script calls. If the server that issues your token needs a different proxy from the marketplace, set that proxy inside the script. The app supplies these variables only when the environment that starts Claude Desktop doesn't already set proxy variables.